The "AI-assisted desktop meeting copilot" is the fourth and last high-level scenario in the Meeting SDK Electron skill of the Zoom plugin, a partner-built Claude plugin in Anthropic's `knowledge-work-plugins` repository. The app joins a meeting via the Electron SDK. Raw data modules or AI-related modules feed AI services, which may be local or remote. A side panel shows a live summary and the action items extracted from the meeting.